**Q: Help me sanity-check a budget. A job sends 10 million tokens to Claude Opus 5.6 and gets 2 million back. What's the bill, and does batching change it?**

A: At base prices, Claude Opus 5.6 charges $4 per million input tokens and $20 per million output tokens. Your job works out like this:

- Input: 10 × $4 = $40
- Output: 2 × $20 = $40
- Total: $80

The 2 million output tokens cost as much as the 10 million input tokens, because each output token is priced at five times an input token.

Sending the same requests through the Batch API earns a 50% discount on both input and output. That brings each half down to $20 and the total to $40.